# Questions after a push: what Code Review's titles say about findings

These answers concern Code Review in Claude Code and the **Claude Code Review** check run that it shows on a pull request.

**The title is "Code review found no issues". What exactly does that establish?**
It establishes that the review finished and that it posted no findings. If the same pull request had an earlier review, one more place deserves a look: the review body, which may give a count of findings the review omitted.

**I pushed, and the title reads "Code review not repeated — earlier findings still open". What happened?**
Code Review held on to the result of a previous review after your latest push, and that review's Important findings have not been closed. You have two options. Push a fix, or comment `@claude review` to get a review anyway.

**The latest push came from PR Steward and wasn't reviewed. Is something broken?**
If the title is **Code review skipped: PR Steward's own push**, the skip reflects a choice your organization made, namely not to run Code Review on PR Steward's pushes. A comment of `@claude review` gets a review regardless of that choice.

**Which of these three titles means that a review ran this time?**
Only **Code review found no issues** reports a review that just finished. The "not repeated" title reports a result kept from before, and the PR Steward title reports a push that wasn't reviewed.